**`"anthropic/alwaysLoad": false` in Claude Code**

`"anthropic/alwaysLoad": false`, placed in an MCP tool's `_meta` object, keeps that tool deferred (loaded on demand through tool search) even when the user's configuration sets `"alwaysLoad": true` for the server. It requires Claude Code v2.1.285 or later and takes effect in three cases only: the server is passed with `--mcp-config`, supplied by an Agent SDK application, or provided by a plugin. On any other server, the tool loads upfront under the user's setting.

```json
"_meta": {
  "anthropic/alwaysLoad": false
}
```